**An internal inbox with a reply button**

Marta builds internal tools in Rust. Her colleagues want one screen with a list of the matters under review on Claude Platform, a detail view and a button for sending an answer. In the API these matters are compliance review cases, and the Anthropic Rust SDK exposes them through the beta resource `client.beta().compliance().review().cases()`. Its three methods match the three parts of her screen.

The list view uses `list(CaseListParams)`, which calls `GET /v1/compliance/review/cases` and returns `Page<BetaComplianceReviewCase>`, a page of cases. The detail view uses `retrieve(CaseRetrieveParams)`, which calls `GET /v1/compliance/review/cases/{case_id}`. The button uses `respond(CaseRespondParams)`, which sends `POST /v1/compliance/review/cases/{case_id}/respond`. Awaiting `retrieve` or `respond` returns a `BetaComplianceReviewCase`, so one display function can accept both results.

```rust
// params is a CaseRespondParams; awaiting yields BetaComplianceReviewCase
client.beta().compliance().review().cases().respond(params).await
```